**Unsharing a legacy Claude artifact**

A legacy artifact, one that shows "Publish" or "Share & copy link" instead of "Share," can be unshared only by its creator and can't be transferred. If the creator has left your organization, there are two options. You can add that person back with the same email address so that they can unshare it. On Enterprise plans, you can instead permanently delete the chat it was made in through the Compliance API.